**Q: Which browser does Claude Cowork actually use on desktop?**

By default, it uses a browser built into the Claude Desktop app. If you'd rather have Claude work in your own Chrome browser, Cowork can do that through Claude in Chrome when Chrome is your preferred browser.

In both cases, Claude driving a browser as part of a Cowork task needs the Claude Desktop app open on your computer, even if the session itself runs in the cloud on Anthropic's servers. Cowork on desktop is available on all paid plans (Pro, Max, Ultra, Team and Enterprise) in Claude Desktop for macOS, Windows and Linux, with the Linux app in beta.